A language-school booking portal has two more login return addresses on its roadmap, one of them hosted by an authentication vendor. The developer's instinct is to launch with one address and add the others when they're needed.

Registering them first is easier. Before publishing a Sign in with Claude (beta) OAuth app, make sure that every redirect URI, the address the browser returns to after sign-in, is registered and that the homepage's hostname is final. At publishing time only the homepage's domain needs proof, so a redirect URI can sit on the vendor's domain.

Once the app is live, a newly added redirect URI must be on a proven domain and sends the app back to review. The domain rules exempt some cases, such as URIs on `localhost`, `127.0.0.1`, or `[::1]`. Extra URIs go on the **Settings** tab in the Claude Console.